`messages.create` is the client method in the Anthropic SDK for Ruby that sends a message to Claude. It is called with the keyword arguments `max_tokens`, `messages` and `model`, and the reply is read from `content` on the object it returns. The complete example below runs on Ruby 3.2.0 or later with the `anthropic` gem.

```ruby
require "bundler/setup"
require "anthropic"

anthropic = Anthropic::Client.new(
  api_key: ENV["ANTHROPIC_API_KEY"] # This is the default and can be omitted
)

message = anthropic.messages.create(
  max_tokens: 1024,
  messages: [{role: "user", content: "Hello, Claude"}],
  model: Anthropic::Model::CLAUDE_OPUS_5_6
)

puts(message.content)
```